# Troubleshooting the environment selector at claude.ai/code

The environment selector is where Claude Code users add, edit, and archive the cloud environments that cloud sessions run in.

**I cannot find the selector.**
It lives on the new-session screen, as the first control in the row under the message box. That screen is reached by finishing web onboarding.

**The selector vanished after I started working.**
This is expected, since it appears only until the first message of a new session is sent. To edit the environment of your own running cloud session, open the **⋯** menu that follows the session title at the top and choose **Edit environment**.

**There is no Cloud heading in the menu.**
The layout depends on the position of the message box. When the box is in the middle of the window, environments are in the **Environments** submenu. The **Cloud** heading is used when the box is anywhere else.

**Default does not seem to be listed.**
With the message box mid-window, type the name Default in the search field at the top of the first menu.

**The list under Cloud looks cut short.**
Select the **More** row to see the remainder.

**I see environments I did not create.**
Shared environments created by an Owner are shown next to your own. Those you create yourself stay personal to your account.

**An environment is already selected, though I never chose one.**
An Owner can set an organization default, which fills the selection until you pick an environment.